**We hold a Priority Tier commitment, yet some Claude API calls come back as standard. What decides that?**

Remaining capacity decides it. When Anthropic handles a request, it assigns Priority Tier if your organization has sufficient Priority Tier capacity on two measures: input tokens per minute and output tokens per minute. Otherwise the request proceeds at standard tier.

Holding a commitment therefore doesn't put every call in Priority Tier. Once traffic goes beyond the committed capacity, requests fall back to standard automatically. A commitment also covers one specific model version, and a request that sets `service_tier` to `"standard_only"` uses only standard capacity.

All of this applies to existing commitments only, since service tiers are legacy and Priority Tier can no longer be purchased.